Tendai runs a small language school and wants a practice partner that students can talk to out loud, without long awkward pauses. She has a working chatbot but no idea how to add ears and a voice.

The Claude Cookbook notebook "Low latency voice assistant with ElevenLabs", published November 24, 2025, builds this in Python as a three-stage pipeline. ElevenLabs speech-to-text transcribes what the user said. Claude receives that transcript and generates a reply. ElevenLabs text-to-speech then turns the reply into audio.

To keep the pauses short, the notebook uses Claude's streaming API, which delivers the first tokens of a reply before the whole answer is finished. It times each stage, so Tendai can see how much latency streaming removes. The Claude model that it uses is `claude-haiku-5-5` with `effort: "low"`.